# Worked example: reading a Claude for Government Compliance API response

A security analyst polls the Compliance API, the audit event feed of Claude for Government, and receives this body:

```json
{
  "data": [
    {
      "id": "activity_01js0example000000000000",
      "type": "user.signed_in",
      "created_at": "2026-07-01T14:22:09.412Z",
      "organization_id": "org_00000000-0000-0000-0000-000000000000",
      "organization_uuid": "00000000-0000-0000-0000-000000000000",
      "actor": {
        "type": "user_actor",
        "user_id": "usr_00000000-0000-0000-0000-000000000000",
        "email_address": "person@agency.example.com"
      },
      "user_id": "usr_00000000-0000-0000-0000-000000000000",
      "user_email": "person@agency.example.com"
    }
  ],
  "has_more": true,
  "first_id": "<opaque cursor>",
  "last_id": "<opaque cursor>"
}
```

**The envelope.** The events sit in `data`. Beside it are `has_more` and the two paging cursors, `first_id` and `last_id`.

**What happened and when.** The `type` is `user.signed_in`. This `created_at` shows three decimal places of seconds, but a parser must accept up to six, or none at all. Other event types add their own fields, such as the name of a key that was created or the role a user was changed to.

**Who did it.** The `actor` object identifies the performer. Here `user_actor` means a person acting through the product or admin portal. The other possible value is `anthropic_actor`, used when Anthropic personnel or systems act on the organization's behalf, as in initial provisioning. That actor names no individual, so the analyst's mapping should not expect one.

**Where it belongs.** This event has values in `organization_id` and `organization_uuid`. With a key created in the tenant admin portal, the feed covers every organization in the tenant plus tenant-level activity: changes to single sign-on, to the list of tenant administrators and to tenant-wide settings. For events tied to no single organization, both fields are `null`, and the parser has to allow for that.